**Worked Example: One Housing Intake from Opening Question to Closing Options**

Suppose a student at a law school clinic meets a new client with a housing problem and runs `/legal-clinic:client-intake`, the intake skill in the legal-clinic plugin from Anthropic's claude-for-legal repository. The skill's instructions lay out how the session proceeds.

*Opening.* The intake begins with a routing question: "Tell me what's going on — what brought you to the clinic today?" The answer places the matter in a practice area.

*Questions.* Question sets for each practice area are stored at `references/intake-templates/[area].md`. If the supervising professor handed over intake forms during cold-start, the plugin's setup step, the question sets were populated from those forms. If the professor provided none, the skill uses its default questions instead.

*A request for advice.* Partway through, the client asks what they should do. The skill tells Claude not to give advice at this stage. Intake exists to gather information, and advice waits until the matter has been analyzed and the professor has reviewed it.

*The write-up.* Claude produces an intake summary labeled "[AI-ASSISTED DRAFT — requires student analysis and attorney review]". The student does not treat it as finished. The student reads it, fixes any point that misstates the client's situation, and builds the analysis on the corrected version.

*The close.* The output ends with the next-steps decision tree, a list of options defined under `## Outputs` in the plugin's CLAUDE.md and tailored to this intake. Claude offers the options, and the lawyer chooses among them.